**Naming top-level properties in an MCP tool's input schema**

If you maintain an MCP server used with Claude Code, keep every top-level property name in a tool's `input_schema` between 1 and 64 characters. The allowed characters are ASCII letters and digits plus underscore, period and hyphen, so a name with a space or a non-ASCII letter breaks the rule. A request carrying such a tool fails API validation as a whole, and Claude Code reports a 400 error containing this text:

```text
tools.N.custom.input_schema.properties: Property keys should match pattern '^[a-zA-Z0-9_.-]{1,64}$'
```